**Decision Guide: Does Your Idea Belong in the MCP Server Card Working Group?**

The Server Card Working Group of the Model Context Protocol (MCP) defines Server Cards, standardized documents that support discovering MCP servers. Check an idea against the group's boundaries before bringing it there.

| Your idea | In scope? | Reason |
| - | - | - |
| An SEP (MCP specification proposal) or extension that defines the card or its document format | Yes | This is the group's specification work. |
| A way to locate a card, such as a well-known URL or resource-based discovery | Yes | The group specifies the discovery mechanism. |
| Guidance for people who write or read cards | Yes | Documentation on authoring and consumption is covered. |
| A modification to the MCP initialization handshake | No | Handshake changes are excluded. |
| A modification to the MCP transport layer | No | Transport changes are excluded. |
| A general-purpose registry or catalog of MCP servers | No | The Registry Working Group owns that topic. |
| Internationalized card content | Not yet | It is excluded until an MCP-wide i18n approach is defined. |

The internationalization (i18n) row differs from the other exclusions because it carries a condition: the exclusion lasts until MCP as a whole has an approach.

If the idea is out of scope and you think the group should take it on anyway, neither the leads nor group consensus can grant that. Scope expansion requires Core Maintainer approval.

If the idea is in scope and changes the specification, classify it. An additive change needs working group consensus and then Core Maintainer approval. A breaking or fundamental change needs both of those plus wider review.